**`model_request_failed_error` on a long-running session**

*Old session, every new turn errors. Its model got retired. Can I switch the model on the session and carry on?*

You can't. An existing Claude Managed Agents (beta) session has no way to change its model. Once the model that its agent uses is retired, each new turn fails with a `session.error` event of type `model_request_failed_error`.

The way forward is a new session. Update the agent to a supported model, resending the model settings you want to keep, and then create a session with the updated agent. In Python that's `client.beta.sessions.create()`. If your code pins an agent version at session creation, point it at the new version so that the new session uses the supported model.